# Following one user profile ID through an EFS key setup

A user profile ID identifies a platform company's customer on Claude Platform. When that customer supplies an encryption key under Enterprise Frontier Safeguards (EFS, in beta), the ID is written onto the key in the customer's cloud and again when the company registers the key. Its placement and letter case depend on the cloud. The table uses `uprof_011CZkZCu8hGbp5mYRQgUmz9` as the example.

| Cloud service | Where the ID goes | Value | Sent back |
| --- | --- | --- | --- |
| AWS KMS | Key policy condition `kms:EncryptionContext:anthropic:user_profile_id` | `["uprof_011CZkZCu8hGbp5mYRQgUmz9"]` | ARN |
| Google Cloud KMS | Label `anthropic-efs-user-profile` | `uprof_011czkzcu8hgbp5myrqgumz9` | Full resource name |
| Azure Key Vault | Tag `anthropic-efs-user-profile` | `uprof_011CZkZCu8hGbp5mYRQgUmz9` | Vault URI, key name, tenant ID |

On AWS, the condition sits in a `StringEquals` block that replaces the one in Anthropic's customer-managed key (CMEK) guide. That block also matches `kms:EncryptionContext:anthropic:org_uuid` to `["<ORGANIZATION_UUID>"]`, filled in with the platform company's organization ID. The AWS customer additionally leaves the key unrestricted by workspace.

Google Cloud and Azure share a name for the marker but differ on case. Google's label takes the ID lowercased, and it is added at the guide's step for the organization label. Azure's tag preserves the capitals and is added alongside the organization tag.

The ID appears once more on the company's side. To register the key with the Admin API, the company creates and validates an external key and sets `user_profile_id` as well. The SDK spellings are `userProfileId` for Java, `userProfileID` for PHP, and `UserProfileID` for C# and Go. Registration ends after validation, short of the attach step.